# Lab Exercise: Fill In the Files API Script

This exercise uses the Claude Files API, which stores an upload for reference from Messages API requests, with the TypeScript SDK (`@anthropic-ai/sdk` 0.119.0 or later, no beta header). The goal is a script that uploads `report.pdf`, reports its ID and size, asks `claude-opus-5-6` for a summary and prints the answer.

**Tasks**

1. Turn a read stream of the PDF into something that can be uploaded, and declare its MIME type.
2. Log the file's ID and its size in bytes.
3. Send a user message with an instruction and the document, titled "Q4 Report", with citations turned on.
4. Print only the text of the reply.

**Solution**

```typescript
import Anthropic, { toFile } from "@anthropic-ai/sdk";
import fs from "fs";

const client = new Anthropic();

const uploaded = await client.files.upload({
  file: await toFile(fs.createReadStream("report.pdf"), undefined, {
    type: "application/pdf",
  }),
});
console.log(uploaded.id, uploaded.size_bytes);

const response = await client.messages.create({
  model: "claude-opus-5-6",
  max_tokens: 16000,
  messages: [
    {
      role: "user",
      content: [
        { type: "text", text: "Summarize the key findings in this report." },
        {
          type: "document",
          source: { type: "file", file_id: uploaded.id },
          title: "Q4 Report",
          citations: { enabled: true },
        },
      ],
    },
  ],
});

for (const block of response.content) {
  if (block.type === "text") console.log(block.text);
}
```

**Marking notes**

For task 1, `toFile` is imported by name and awaited, and `{ type: "application/pdf" }` is its third argument, after `undefined`. For task 2, the upload result exposes `id` and `size_bytes`; the `id` is what later becomes `file_id`. For task 3, `title` and `citations` are siblings of `source` on the document block. For task 4, the solution walks through `response.content` and reads `block.text` only after confirming that `block.type` is `"text"`.